GitHub Actions and GitLab CI/CD differ in which Claude Code providers support them. Claude Code GitHub Actions works with a Claude subscription, the Anthropic Console, Amazon Bedrock, Google Cloud (Google managed), and Microsoft Foundry. It does not work with Claude Platform on AWS or Google Cloud (Anthropic managed). Claude Code GitLab CI/CD works on all seven providers.